Insecure settings that differ from a product's defaults are routinely exploited, and gating what a default install exposes does nothing about them. A user who applies gates to default-reachable code therefore still has those non-default configurations unaddressed. That caveat comes from the scope and limits written into the Default Attack Surface Reduction stage of the attack-surface-analysis skill, part of Anthropic's Claude Security plugin for Claude Code, whose method is confined to the default configuration.